`daily-production-report`, in the Claude for Manufacturing plugin, does a lockout check on every run, before step 1 of its workflow, to find the machines to lock out. It runs this script unless the `morning-plant-pulse` skill already ran it in Chain 3, the overnight chain:

```
python3 -I <this skill's folder>/../morning-plant-pulse/scripts/pulse_compute.py \
  --exports <export folder> --safety-only [--profile <profile_path>] [--diagnoses <folder of diagnosis records>]
```

The `--profile` option is left out when the report is for a site other than the profile's default. Outside Chain 3, the script is never run with `--out`, because the figures come from the skill's own later steps.